Since signing in to the company's Claude apps gateway with `/login`, Dmitri sees no Claude Code metrics arriving at the collector he set in `OTEL_EXPORTER_OTLP_ENDPOINT` on his workstation. The variable is still set correctly.

In sessions signed in through `/login`, the Claude Code CLI sends its OpenTelemetry Protocol (OTLP/HTTP) exports to the gateway rather than to a locally set `OTEL_EXPORTER_OTLP_ENDPOINT`. The exception is a gateway policy that names the collector as the endpoint. The gateway relays the exports it receives to the destinations listed in `telemetry.forward_to`.

If a signal has no destination configured, the gateway accepts it and discards it. Dmitri should ask the gateway's operator either to add the collector under `telemetry.forward_to` or to name it in a policy.